**Q: I'm writing a parser for Claude's `cost_report` analytics endpoint. What top-level keys should I expect on success?**

A 200 response from the legacy Claude Enterprise cost report, `GET /v1/organizations/analytics/cost_report`, is a JSON object with five top-level fields:

- `data`: the array of time buckets for this page, oldest first.
- `data_refreshed_at`: the RFC 3339 timestamp of the newest data refresh the request reads, or null when no export yet covers any part of the range.
- `has_more`: a boolean saying whether another page exists.
- `next_page`: an opaque cursor, or null when `has_more` is false.
- `organization_id`: the ID of the organization.

Calling it takes a Claude Enterprise plan and an API key with the `read:analytics` scope. A new integration belongs on `GET /v1/organizations/analytics/cost` in the Usage and Cost Analytics API.